# Retrospective Template for a Project Completed with Claude

Use this template after finishing the Description-Discernment loop lesson in Claude Academy's course "AI Fluency: Framework Foundations." In that lesson you apply two skills to a real project with Claude: Description, or communicating what you need, and Discernment, or evaluating what you receive. The lesson sets the goal of collaborative results that surpass what a human or an AI could achieve separately. The course recommends pausing to reflect before moving on.

## Reference: the three evaluations

During the Discern step of each loop, you made three kinds of assessment. Recalling them gives you material for the questions below.

- **Product Discernment** looked at the output itself.
- **Process Discernment** looked at the way Claude approached the task.
- **Performance Discernment** asked whether Claude's behavior was the most helpful for what you needed.

## Reflection questions

**1. Patterns in description.** Which types of descriptions led to the best outcomes?

*Sample entry: "Requests that named a length and a format needed the fewest revisions on my newsletter."*

**2. Balance of effort.** Which took more work from you, Description or Discernment, and why do you think that was?

*Sample entry: "Discernment took more. Reading each draft was quick, but assessing how Claude had approached the comparison task took real attention."*

**3. Plan versus execution.** How did the project as carried out compare with your initial plan, and what did you adjust along the way?

*Sample entry: "I had planned to write the headlines alone and ended up treating them as a shared task."*

The sample entries are illustrations. Replace them with observations from your own project.